Bootstrap-delivered model configuration, meaning model settings that a bootstrap server supplies to Claude Desktop, began to be forwarded to Claude Code sessions in v1.21459.0 (2026-07-14). The change was specific to third-party (3P) deployments, where Claude Code sessions now receive the model configuration that arrived through bootstrap.